**Do I need the newest Claude model to use keep-tail compaction? We're still on Claude Sonnet 4.6.**

You don't. Claude Sonnet 4.6 is supported on the Claude API. Keep-tail compaction, the beta pattern (header `compact-2026-09-04`) that summarizes older turns while retaining recent ones word for word, works there with these models:

- **Claude Fable:** 5.2, 5.1 and 5
- **Claude Mythos:** 5.2, 5.1, 5 and Claude Mythos Preview
- **Claude Opus:** 5.6, 5.5, 5, 4.8, 4.7 and 4.6
- **Claude Sonnet:** 5.6, 5.5, 5 and 4.6
- **Claude Haiku:** 5.5

The model IDs follow the names, such as `claude-sonnet-4-6`, `claude-opus-5-6`, `claude-haiku-5-5` and `claude-mythos-preview`. That full list applies to the Claude API, and another platform may carry fewer models. Claude Sonnet 4.6, for instance, is listed for Amazon Bedrock (`bedrock-runtime`) but not for Amazon Bedrock's other listing.